**A separate HIPAA-ready organization for models that need retention**

A separate HIPAA-ready organization is the arrangement to ask about when protected health information (PHI) is to be used with a Claude model that requires 30-day retention, such as Claude Opus 5.6. Raise it with Anthropic support or the account team, and hold back PHI until they confirm that the organization is ready. An existing Business Associate Agreement (BAA) may cover PHI only when zero data retention (ZDR) is used. Under such a BAA, PHI must not go through a Claude API workspace with 30-day retention.